An infinite-scroll feed of employees' desktop Claude conversations is taking shape at a solar installer, and the developer needs to know what to send when someone reaches the bottom and when to hide the spinner.

The Compliance API's local session list (Claude Enterprise, sessions on users' machines) suits the layout, since it sorts newest first by `created_at` and breaks ties in a fixed server-side order. Each response holds up to `limit` sessions: 100 by default, 500 at most. To load more, send the response's `next_page` token as `page`:

```bash
curl --fail-with-body -sS -G \
  "https://api.anthropic.com/v1/compliance/apps/sessions/local" \
  -H "x-api-key: $ANTHROPIC_COMPLIANCE_ACCESS_KEY" \
  -H "anthropic-version: 2026-10-21" \
  --data-urlencode "page=page_AAEfQx7mPdLkq9Rt2VwHbZk"
```

Stop when `next_page` is `null`; no `has_more` field exists to check. Pagination moves forward only, so the feed keeps earlier rows itself.